Ibrahim maintains an open-source library and has Claude Code delegate the reading of incoming issues and third-party documentation to helper agents. He worries about a stranger planting instructions in one of those texts, so that the helper reads them and they end up steering the work.

That attack is called indirect prompt injection: the hostile instructions arrive through content that gets read, not through what the user types. The relevant part of Claude Code is the Agent tool, through which work goes to subagents. Claude Code 2.1.210, released July 14, 2026, hardened the Agent tool against indirect prompt injection via content a subagent read.

Ibrahim's step is to run `claude --version` and update if he is below 2.1.210. The release described the change as hardening, which is not a claim that every such attack is stopped.